**Checking protocol compatibility before connecting to an MCP server**

Before opening a transport, a Model Context Protocol (MCP) client can decide whether attempting a connection to a remote server is possible by reading which protocol versions that server supports. The information is available without a live connection when the server publishes an MCP Server Card, the optional discovery document introduced by SEP-2127, a Final proposal created on 2026-01-21. The card field that answers this question is `supportedProtocolVersions`.